**Is a file lost if Claude's code execution tool writes it somewhere other than the output folder?**

No. The API returns only files at the top level of `$OUTPUT_DIR`, the directory each shell command gets for delivering files. Anything written elsewhere, such as `/tmp`, stays in the container. Reuse that container and ask for a copy. In the Python SDK, with `earlier` as the response that produced the file:

```python
response = client.messages.create(
    model="claude-opus-5-6",
    max_tokens=4096,
    container=earlier.container.id,
    messages=[{
        "role": "user",
        "content": "Copy /tmp/heatmap.png into $OUTPUT_DIR and list that directory in the same command",
    }],
    tools=[{"type": "code_execution_20250825", "name": "code_execution"}],
)
```

The `file_id` then appears in the Bash result's `content` list. This works only before the container expires; a request that references an expired container returns an error.